Every Monday, Ayesha Gordon, finance lead at a travel agency, asks the same question: how much did the ads cost last week, and what came back? She wants the answer split by platform and then down to individual ads.

Windsor.ai for Paid Media, a plugin in the Claude marketplace, reports spend, clicks and conversions by platform, campaign, ad set and ad. It adds CPA (cost per acquisition) and ROAS (return on ad spend), with a condition the listing states: those two appear where reported. Ayesha can therefore expect spend, clicks and conversions at each of the four levels, but should not assume CPA and ROAS will be present in every case. The plugin covers Google Ads, Meta Ads, TikTok Ads, LinkedIn Ads, Microsoft Ads and Amazon Ads.